Ravi is testing his recipe-costing server with a few different client apps. One of them is refused for lacking a permission, sends him through sign-in again, and comes back with the same permissions as before.

This follows from how the Model Context Protocol (MCP) Python SDK answers unauthorized requests. It doesn't put `scope` in its challenges, so the response doesn't tell the client which permission to request. After a `401`, clients find the scopes in `scopes_supported`, a field of the Protected Resource Metadata document that the SDK serves. After a `403`, which a token without one of `required_scopes` receives, some clients request only the scopes they already have. Step-up authorization, where a client goes back for more access after a refusal, might therefore not get the missing scope.